Keeping context and giving nuanced, educational responses were the qualities that set Claude apart when one higher-education company compared different models, according to its CEO, David James Clarke IV. A further consideration, which Anthropic's case study calls crucial to academic integrity, was anonymizing student information while still personalizing support. The company was Praxis AI, which builds digital twins of professors and switched its default model to Claude 3.5 Sonnet.